**Company Profile versus practice profiles**

The Company Profile in Claude for Legal, Anthropic's set of plugins for legal workflows, holds the facts that stay true regardless of which plugin is in use. Material specific to one plugin is kept elsewhere, in per-plugin practice profiles. These cover playbooks, review frameworks, house style and matter workspaces, and they live alongside the Company Profile in each plugin's folder. The template for the shared file, `references/company-profile-template.md`, states this split in its closing note.